**Skills over MCP: what the beta adds to Claude**

On November 24, 2026, the Claude changelog published an entry titled "MCP servers now deliver skills." It announced a beta feature called Skills over MCP, which lets an MCP server bring its own skills and deliver them alongside its tools. The entry was filed under the Plugins feature and the Engineering department.

The beta covers Claude and Claude Code. Claude Code must be v2.1.331 or later, and the feature runs there in two places: the terminal and the Code tab of the Desktop app. At the time of the announcement, it was also rolling out in the VS Code extension.

Whether the feature starts enabled depends on the plan. Pro, Max, and Ultra plans have Skills over MCP on by default. Team and Enterprise plans work differently: for members who sign in with /login, the feature is off until an admin, specifically an Owner, turns it on.

Anthropic attached a security warning to the release, and it rests on two properties of server-delivered skills. The server controls its skills and can change them at any time, so a skill may differ later from the version a user first saw. A skill can also direct Claude to run code. For those reasons, Anthropic tells users to use servers they trust.